Failing test output, error reports, security warnings, and confirmations for destructive actions are things you need in full to act safely, so they aren't trimmed even when Claude Code is set to give short replies. Asking Claude to explain something or to give more detail also brings a complete answer. These are the exceptions built into the Concise output style, which otherwise leaves out preamble, narration, and recaps.